A docketing specialist's firm has replaced its document storage and revised the form that inventors fill in to report new ideas. He needs to find where the IP assistant keeps track of each.

The ip-legal plugin in Anthropic's claude-for-legal repository records them in its practice profile, and `/ip-legal:customize` shows that profile as a grouped map with a one-line summary of the current value.

The inventors' form falls under Workflow. That section covers matter workspaces, including matter IDs and family IDs, plus the docket feed and the invention intake form.

The storage change falls under Integrations. That section covers the status and fallbacks of the patent docket system, trademark office connectors, Slack and document storage.

He picks a section or describes the change in his own words. The skill then has Claude show the current value, ask for the new one, explain the downstream effect, confirm and write it.